**Claude Opus 5.6 as a destination for thinking blocks**

Claude Opus 5.6 uses earlier-turn reasoning from its own thinking blocks and from those of Claude Fable 5.2, Mythos 5.2, Opus 5.5, Opus 5, Sonnet 5.6, Sonnet 5.5, and Haiku 5.5. The gap is the older Fable and Mythos versions: it can't read blocks from Fable 5.1, Mythos 5.1, Fable 5, or Mythos 5. An unreadable block causes no error; the API leaves it out of that request and doesn't bill it.